**I assumed GitLab only used Claude for coding, being a DevSecOps company. Right?**

No, the reported uses were much broader. In Anthropic's case study, GitLab team members said they used Claude for Work for writing, brainstorming, research and problem-solving, and those general uses supported more specific workflows in departments across the organization. Taylor McCaslin, GitLab's product lead for AI and ML tech, said: "We are finding endless use cases for Claude. It's the most utilized new tool I've seen." Developers did use Claude at GitLab, but so did sales, marketing and technical writing teams.